# Five mistaken beliefs about the browser use tool

Each statement below concerns `browser_toolset_20260801`, the client toolset through which Claude operates a browser that the application runs. Each is wrong.

**"Browser use and computer use can't appear in one request."** They can. The `tools` array may hold the browser toolset next to custom tools, other Anthropic-provided tools, and any computer use tool version that the chosen model accepts.

**"When both are present, a coordinate means the same spot in either."** The two tools function separately. Viewport pixels apply to browser calls, and desktop screenshot pixels apply to computer calls.

**"Individual members can be deferred while others load normally."** The `defer_loading` field in `configs`, `false` unless changed, governs whether the toolset's definition is deferred for tool search, and all enabled members must end up with the same value. With `javascript_exec`, `file_upload`, `read_console`, and `read_network` left disabled, deferral requires setting the field on the remaining 27 members.

**"`javascript_exec` runs with limited access to the page."** Code sent through this optional member executes in the page's context with every privilege the page has, cookies, storage, and same-origin requests among them. It belongs only in sessions without credentials, with the domain allowlist still enforced, the code logged, and the result regarded as untrusted.

**"The script must end in `return` to produce a value."** The `text` input is an expression, and the value of the last expression comes back as text. To read a page's title, the input would be:

```json
{ "text": "document.title" }
```